A Claude Enterprise user learning on their own can choose an Anthropic resource by need. Someone who wants an interactive course on fundamentals, prompt engineering or advanced features goes to Claude Academy. A person looking for examples of how Claude is applied in various business functions browses the Use Case Library. Questions about Claude Enterprise itself are covered by the documentation and FAQs in the Help Center. For help with Claude Code or the API, the place is the Docs Site. Together these are the self-service learning resources.